**Q: Does Gradial use Claude for anything besides writing content?**

It does, in QA and governance as well as customer onboarding. For QA and governance, Claude helps perform brand compliance checks, accessibility validation against WCAG 2.2, and content QA against customer-defined rules. Every output gets validated before it goes live. During onboarding, Claude processes a customer's brand guidelines, design system documentation and component libraries to extract the structured rules that power downstream execution. These uses are described in Anthropic's case study of Gradial, an AI-native platform that carries out marketing operations for enterprise teams, which covers the company's work with Claude Opus 4.7.